A user may have the MongoDB MCP server installed while its required environment variables are still not configured. This is one of the situations covered by a skill that walks users through configuring the key options of the server. The skill is `mongodb-mcp-setup`, and it comes with the MongoDB (Self-Managed MCP) plugin in the Claude marketplace.